Suppose your Claude organization allows 4,000 requests per minute on a model group and you set a workspace override of 5,000 for `requests_per_minute` with the Rate Limits API. The value 5,000 is saved, but the workspace is held to 4,000, since enforcement uses the smaller number when a workspace override and an organization limit cover the same limiter type. A stored `value` is therefore not always the enforced one. To spot the gap, compare `value` with `org_limit`, the response field that carries the organization's figure.